Wei, a site reliability engineer, tracks release holdups in a spreadsheet that teammates fill in by hand. He wants an automatic record of when Claude Code let an action through, when it stopped one, and what made the call.

Claude Code's OpenTelemetry export provides this. Exporting events takes `CLAUDE_CODE_ENABLE_TELEMETRY` and `OTEL_LOGS_EXPORTER`. Once events flow, a permission decision event records a timestamp, an allow or block verdict, and whether a hook made the decision. A hook is a script that runs before Claude acts and can allow, ask or block.

The version matters for Wei's numbers. Builds released before mid-November 2026, including 2.1.309, leave no such record when a managed hook, one defined in admin-owned managed settings, refuses a direct tool call. On those builds, his data will be missing those refusals.